**`BetaManagedAgentsDeployment` as the result of Unpause Deployment**

`BetaManagedAgentsDeployment` is the object that the beta Claude API endpoint Unpause Deployment (`POST /v1/deployments/{deployment_id}/unpause`) returns. It describes a Managed Agents deployment, meaning a configured instance of an agent. Anthropic's example 200 response shows the unpaused deployment with these values among its fields:

```json
{
  "paused_reason": null,
  "status": "active",
  "type": "deployment"
}
```